**Choosing which settings files an SDK agent loads**

Settings files such as `.claude/settings.json` hold permission rules, hooks and other Claude Code configuration, and a Claude Agent SDK agent picks up user, project and local ones by default. Keeping personal or project settings out means listing only the sources you want. An empty list skips all three, and CLAUDE.md loading follows the same list. The option is `setting_sources` in Python and `settingSources` in TypeScript.

```python
options = ClaudeAgentOptions(setting_sources=[])
```